**`clientSecretPostTokenEndpointAuth` and the other refresh settings (Java)**

`clientSecretPostTokenEndpointAuth(...)` passes the OAuth client secret when an MCP OAuth credential is created in a Claude Managed Agents vault, the beta holder of MCP server credentials. It is a method on `BetaManagedAgentsMcpOAuthRefreshParams.builder()` in the Anthropic Java SDK. The same builder takes `tokenEndpoint`, `clientId`, `scope` and `refreshToken`, and together these form the credential's refresh settings.

```java
var refresh = BetaManagedAgentsMcpOAuthRefreshParams.builder()
    .tokenEndpoint("https://slack.com/api/oauth.v2.access")
    .clientId("1234567890.0987654321")
    .scope("channels:read chat:write")
    .refreshToken("xoxe-1-...")
    .clientSecretPostTokenEndpointAuth("abc123...")
    .build();
```